Remote Control lets you continue a Claude Desktop SSH session, which runs Claude Code on a remote machine, from your phone or a browser. The order is to check the Remote Control requirements, send the session's first message in Desktop, and then connect the session to Remote Control. For long or overnight tasks, keep Desktop running, signed in, and connected to the remote machine.